`claude: command not found`, seen after running `claude plugin install ...`, means the shell couldn't locate the Claude Code `claude` binary at all. On Windows the same problem reads `'claude' is not recognized as the name of a cmdlet` or `'claude' is not recognized as an internal or external command`. The plugin command is not at fault. Verify your PATH, then run the plugin command again.